**If my Rust handler returns an error on a permission value it doesn't recognize, does that kill the Claude Managed Agents session?**

Returning `Err(anthropic::Error::other(problem))` ends your client's loop only, and the session stays open. It is a suitable body for the catch-all arm when you match `&call.evaluated_permission` on an `AgentCustomToolUse` event in the Managed Agents beta. After the arms for `Allow`, `Ask` and `Deny`, that last arm receives `None` or an unrecognized value, and it must not run the tool.

```rust
// Last arm of: match &call.evaluated_permission
other => {
    let problem = format!("Not running {}: its permission is {other:?}", call.id);
    return Err(anthropic::Error::other(problem));
}
```

The message records both the call's ID and the value that your code saw.